Deciding whether a cheaper Claude model and effort combination has really cleared the quality floor, and whether it should be promoted to incumbent (the configuration to beat), requires knowing how far scores move by chance. A developer gets that figure ahead of the search, either by running the incumbent configuration several times or by computing pass@k from results files already on hand. The figure is called the noise bar, and it should exist before the model × effort walk begins.